**Keeping Claude within `.claude/worktrees/`**

Confining Claude to the `.claude/worktrees/` folder began to require two deny rules outside Claude Desktop with the January 6, 2027 release of Claude Code, version 2.1.361. One rule denies `ExitWorktree` and the other denies `EnterWorktree`. Before that release the first rule was sufficient by itself, and Claude Desktop was left out of the change, so a lone `ExitWorktree` deny still holds there.